**Worked example: reading the Step 4 summary of the clinical-trial-protocol skill**

When Step 4 (Clinical Protocol Operations and Statistics) ends, the clinical-trial-protocol skill in Anthropic's healthcare plugin (repository anthropics/healthcare) directs Claude to print a concise summary. It should give the intervention name, the protocol version and date, the step's completion status, the sections generated, the operations file with its size, the sample size results, a DRAFT disclaimer, and a pointer to Step 5 for final concatenation.

The sample size block in the skill's example output has four lines of results:

```
📊 Sample Size Calculation:
  • Primary Endpoint: [Endpoint name]
  • Sample Size Per Arm: [n_per_arm]
  • Total Enrollment Target: [adjusted_n_total]
  • Power: [power]%, Alpha: [alpha]
```

Further down comes the disclaimer, which calls the protocol preliminary. IRB stands for Institutional Review Board, IND for Investigational New Drug, and IDE for Investigational Device Exemption.

```
⚠️  DRAFT STATUS: This protocol is preliminary and requires:
  • Biostatistician review and validation of sample size
  • Clinical expert review of all content
  • IRB approval before implementation
  • FDA Pre-Submission or IND/IDE feedback
  • Legal/compliance review
```

A numbered list of five next steps closes the example. The user first proceeds to Step 5 so that all sections are concatenated into the final protocol, and then reviews that complete protocol. Third comes validating the sample size calculation with a biostatistician. Submission to FDA for a Pre-Submission meeting is fourth and is marked "if applicable". Submission to the IRB for approval is the last item.